**How many custom labels fit on one session?**

Eight is the ceiling. A team that tags each Claude Managed Agents session with its own values, such as a ticket number, a project name and an owner, uses three of the eight available keys in that example. A scheme needing nine keys exceeds the maximum and has to be trimmed. These user-provided key-value pairs live in the session object's `metadata` field.